The **Programs** area of the Verification Portal looks empty to the admin of a museum audio-guide builder. The agreement that a colleague mentioned, for offering client museums a no-retention option, isn't there.

The missing item is Claude Platform's **Platform Zero Data Retention terms**, which a company accepts before it gets Anthropic's list for checking which customers are eligible for zero data retention (ZDR). When the portal doesn't show them, the admin asks the Anthropic account team before continuing. If the builder uses Claude Models on Google Cloud (Google managed), a project might first need to be linked for **Customer use**. The admin shouldn't guess which one, but should ask the account team which project to link and read the guidance on keeping ZDR off a Google Cloud project.